**Our Claude apps gateway rollout is finished. Can I bring the sign-in rate limits back down now?**

That depends on whether your identity provider (IdP) issues refresh tokens. If it does, Claude Code renews gateway sessions silently, and you can lower both `rate_limits.device_authorization` and `rate_limits.device_verify` once the rollout is over.

If your IdP doesn't issue refresh tokens, developers have to sign in again each time the period set by `session.ttl_hours` passes. In that case keep both limits raised, and size them so they also absorb those recurring sign-ins from developers who share an IP address.